A chief information security officer is drafting a memo that would ban AI tools at work outright. A colleague asks whether a ban will stop people or just move their usage out of sight.

Joe Tustin, Principal Technologist for Applied AI at the cybersecurity company Cyera, argues the latter in Anthropic's case study on Cyera's Claude Enterprise rollout. "Saying no AI is not a strategy," he said. "You end up with people that use AI on their own, completely outside their company's network." This is shadow AI: employees using AI tools without their security team's oversight, a pattern the case study says Cyera's own customers show. Tustin's recommendation is specific: "If you're worried about shadow AI, you need to give them a sandbox environment to test in."